A developer at a hiking-trail guide company is building a history panel for a skill: it shows each past revision and lets teammates open one. Since the panel enumerates revisions, he labels it as needing the permission for listing.

That label is wrong. Claude Models on Google Cloud (Anthropic managed) puts version listing under `skills.get`, which authorizes four routes:

```
GET /v1/skills/{skill_id}
GET /v1/skills/{skill_id}/versions
GET /v1/skills/{skill_id}/versions/{version}
GET /v1/skills/{skill_id}/versions/{version}/content
```

`skills.list` authorizes `GET /v1/skills`, the collection of skills itself.

Skills have five IAM permissions in total. The read-only pair, `skills.get` and `skills.list`, belongs to the Admin, User and Viewer roles. The other three, `skills.create`, `skills.update` and `skills.delete`, belong to Admin and User only. The history panel only reads, so teammates with `roles/claude.viewer` can use all of it, including opening a version's content. He changes the label to `skills.get`.